Suppose a chat feature built on Claude feels slow to its users. The developer can reconsider which model handles the request, with Claude Haiku 5.5 rated fastest relative to the current lineup. Other options are adjusting the `effort` level that steers thinking depth, reshaping the prompt, and streaming the output. Real response time varies with how long the prompt and output are and how much thinking effort is used. These approaches are collected in the guide titled Reduce latency.